Clients may need an edit of their own when self-hosted Claude Managed Agents rolls back to 0.17.0 or an earlier release. Those older releases can reject a particular beta, so take it out during the period when your clients aren't running. The beta to drop is `self-hosted-2026-12-01`.